A history teacher wants her class to gather photos, notes, and links about a local landmark in one shared place, arranged so everyone can see what the others have found. A colleague mentions that the school uses Padlet, and she asks what that is.

Padlet is a visual board platform. Teachers, students, and teams use it to collect, organize, and share content, and the collaborative boards where that content lives are called padlets. Her class project would be one padlet: students contribute their finds, the group arranges them, and the board is shared among them.

The platform also has a connector for Claude, the Padlet connector, which links a user's own Padlet account so the user can work with their padlets in conversation.